**If we delete our customer-managed key in the KMS, can we just recreate our organization webhook endpoints from scratch?**

You can't. Anthropic stores endpoints for organization webhooks (beta, Claude API) in your default workspace, and an endpoint depends on that workspace's customer-managed encryption key once the key encrypts any of its values. Deleting the key in your key management service (KMS) makes the failures of an unusable key permanent.

Deliveries to dependent endpoints never resume, and get and delete requests for them keep failing. List requests keep failing too when any endpoint depends on the key. On top of that, you can't create another endpoint. A key that is only temporarily unusable is different: the endpoints stay enabled, and deliveries resume when Anthropic can use it again.